**Briefing: top-level attributes returned by `anthropic_beta_environment`**

The Anthropic Terraform provider, now in public beta, includes a data source called `anthropic_beta_environment`. It returns nine top-level read-only attributes, which fall into four groups.

*Identity and labels.* `id` is the ID of the resource, and `name` is the human-readable name for the environment. Two attributes carry content that a user supplied. `description` is a user-provided String that is null when unset, and `metadata` is a Map of String that holds user-provided key-value pairs.

*Timestamps.* Three Strings use the RFC 3339 format. `created_at` records when the environment was created, and `updated_at` records when it was last updated. `archived_at` records when it was archived and is null if the environment is not archived.

*Visibility.* `scope` is a String with two available values. An environment whose scope is "organization" is visible to all accounts. An environment whose scope is "account" is visible only to the account that owns it.

*Configuration.* `config` is a nested attribute that holds the environment configuration.

Two of these attributes have a documented null case, and a configuration that consumes them should allow for it. A null `archived_at` signals an environment that has not been archived, and a null `description` signals that no description has been set. In alphabetical order, the full set is `archived_at`, `config`, `created_at`, `description`, `id`, `metadata`, `name`, `scope` and `updated_at`.